**A dedicated user profile for the customer's organization (Linked billing, Claude Platform beta)**

A profile for the customer's organization is the extra user profile that Anthropic recommends creating when your product already keeps one profile per person and several of those people work for the same customer. It is the profile that you link. The reason is a limit in Linked billing (beta), the feature that bills Claude API requests to a customer's Claude organization: only one profile can link each organization.